# How to break and heal a credential in the road trip planner quickstart

The road trip planner in anthropics/claude-quickstarts calls vendor APIs with keys its agent cannot read. The sandbox holds only a placeholder, and each vault credential's `injection_location` says where the real value may be swapped in: the header or the body.

**1. See normal behavior.** Ask for a trip. The planner (configured with `claude-sonnet-5`) resolves the parks through `/parks?q=...`, then plans from what the APIs return. It budgets itself to five `curl` calls per question, each to an allowed host. The "thinking..." status comes from the `agent.thinking` preview, because the buffered thinking event lands only when thinking ends.

**2. Turn header injection off** for the National Park Service (NPS) key. The vault ID is in `claude-lock.json`, and the credential is found by its secret name:

```bash
vault=$(jq -r '.resources["./vaults/roadtrip-planner.yaml"].id' claude-lock.json)
nps=$(ant beta:vaults:credentials list --vault-id "$vault" --format jsonl | jq -r 'select(.auth.secret_name == "NATIONAL_PARK_SERVICE_API_KEY").id')
ant beta:vaults:credentials update \
  --vault-id "$vault" \
  --credential-id "$nps" \
  --auth '{type: environment_variable, injection_location: {header: false, body: true}}'
```

The update needs no secret rotation and no redeploy.

**3. Ask "is anything closed at the park right now".** NPS accepts its key only in a header. Nothing substitutes the placeholder now, so the call carries it literally and a 4xx lands in the tool rail. According to the README, the agent shows the status and body, retries the documented header location once, then states plainly that NPS is rejecting its key while it keeps planning with the weather API.

**4. Heal it.** Rerun the update with `injection_location: {header: true, body: false}`.

The experiment also works on `WINDY_API_KEY` with the two booleans inverted, since Windy documents only body auth.